**Q: Since Claude Code's `settings-hipaa.json` pins `"$defaults"` in the auto mode `environment` list, I assume developers can't change which destinations count as trusted. Have I got that right?**

That assumption is mistaken. In this example file from the anthropics/claude-code repository, the `"$defaults"` pin in `environment` keeps the built-in sensitivity entries, and a developer's own list can't replace them. The pin doesn't limit what auto mode's data exfiltration rule trusts. Entries that a developer puts in their own `environment` list are still added, and the rule treats the repositories, domains, and buckets listed there as trusted. A developer who adds a domain or bucket to that list makes it trusted for the rule even with the pin in place.